On his first week at a startup, Oliver keeps opening unfamiliar Python files, copying their text into a prompt and asking what they do. His team has an internal assistant built on the Claude API, and he would rather just name the file.

With Claude's text editor tool enabled in that assistant, he can. The Claude Academy course "Building with the Claude API" shows the request "Open the ./main.py file and summarize its contents". Claude uses the tool to view the file, reads the contents, and provides a summary. Oliver supplies only the path. For this to work, the assistant's developers include the schema stub for their model in requests and implement the function that reads the file, because Claude requests the view while the application performs it.